**Q: On our Claude Code self-hosted runner, people re-open sessions and then do nothing in them. When do those get released, and can I count them?**

Claude Code 2.1.337 (December 4, 2026) addressed both points. It changed the self-hosted runner so that a session re-opened with nothing to run was released at `--release-idle-session-min`, if that is sooner than the release would otherwise be. The flag therefore only brings the release forward for these sessions.

For counting, the same release introduced a `ready_idle_sessions` metric, which counts such sessions: the ones re-opened with nothing to run. Watch that metric to see how many of them your runner holds, and review your `--release-idle-session-min` value, since it affects when they are let go.